Each tabletop campaign in a game-master companion app has its own collection of long-lived notes: characters, places, unresolved plots. The backend opens a collection when a campaign starts, shows it in a picker, edits it, and shelves or discards it at the end. On Claude Platform on AWS such a collection is a memory store, and the backend's AWS IAM role needs the action behind each route it calls.

| Action (prefix `aws-external-anthropic:`) | Route |
| --- | --- |
| `CreateMemoryStore` | `POST /v1/memory_stores` |
| `ListMemoryStores` | `GET /v1/memory_stores` |
| `GetMemoryStore` | `GET /v1/memory_stores/{id}` |
| `UpdateMemoryStore` | `POST /v1/memory_stores/{id}` |
| `ArchiveMemoryStore` | `POST /v1/memory_stores/{id}/archive` |
| `DeleteMemoryStore` | `DELETE /v1/memory_stores/{id}` |

Listing all stores and opening one store are separate grants, so the picker needs `ListMemoryStores` and the campaign detail view needs `GetMemoryStore`.